A technical writer offers her product's settings reference page as the complete list for a security review. She also asks whether environment variables will be counted.

The Configuration Interaction Audit, stage 3 of the attack-surface-analysis skill in the Claude Security plugin for Claude Code, builds its list from code instead. Options are enumerated from parser ground truth: option registries, config-file parsers and CLI flag tables. Documentation such as her page is used as a source of intent claims and never as the inventory.

The scope is options read at runtime from a configuration file or CLI flags. Where another source, such as an environment variable or a runtime command, writes the same internal variable, Claude records it as a precedence source for that variable.